BiggerPockets is a plugin listed in the Claude marketplace on claude.com. It brings real estate investment analysis into Claude and covers two kinds of work. The first is underwriting real estate deals, which means working through a deal's numbers with the deal calculators that investors use on BiggerPockets.com. The second is searching BiggerPockets' investing library, a collection of forum discussions and blog articles. Content search is open to all BiggerPockets members, while the calculators require BiggerPockets Pro or an active free Pro trial.